A reconciliation check that asserts "thread costs added together equal session cost" is unreliable on Claude Managed Agents (beta). Two things open the gap. Rounding happens independently for every thread, and the charge for the session's running time isn't included in any thread's figure. When the numbers disagree, trust the `list_cost` in the session's own `usage` object, which prices cumulative consumption at public list rates.